**I assumed the pitch-agent deck-refresh skill only works inside PowerPoint. Is that right?**

No. The deck-refresh skill in Anthropic's financial-services repository works in both the PowerPoint add-in and chat, and it tells Claude to identify which environment it is in before starting. The editing mechanism differs between the two. In the add-in, the deck is open live, so Claude edits text runs, table cells and chart data directly. In chat, the deck is an uploaded file, so Claude regenerates the affected slides with the new values, keeps every other element exactly as it was, and writes the result back to the file. The intent is identical in both: the smallest possible change, with existing formatting intact.